A deputy general counsel has several suggested playbook changes waiting. He likes one, dislikes another, wants to reword a third and needs more time on the last. He worries that he will be asked to approve them all as a batch.

The `review-proposals` skill in Anthropic's Commercial Counsel plugin (`commercial-legal`, from the anthropics/claude-for-legal repository) does not batch them. It tells Claude to present the playbook-monitor agent's update proposals one at a time, to show the full proposal block for each, and to offer four options: Accept, Reject, Edit and Defer. Each of his reactions therefore has a matching choice. After he runs `/commercial-legal:review-proposals`, he can Accept the first proposal, Reject the second, Edit the third and Defer the fourth, reading each in full as it comes up.